Halfway through a quiz, a classroom app inserts a system message telling Claude the teacher has switched topics. The app's multi-provider adapter gathers every system message it finds and merges them at the top of the request, and all of Claude's earlier reasoning stops counting.

The merge is the cause. On the Claude API, preserved thinking requires that the conversation before each replayed `thinking` block be unchanged. Moving a mid-conversation `role: "system"` message into the top-level `system` field invalidates every thinking block in the conversation.

An adapter, like any library, proxy or gateway, should leave such a message where the caller put it. A mid-conversation `role: "system"` message that stays in place and is replayed verbatim does not trip the check, so the fix is to delete the merging step for Claude requests.